A logistics company signs up for a route-notes assistant, approves the connection without trouble, and then every request charged to it fails with `403 user_profile_not_billable`. The assistant's developer has confirmed his credential and searches his own tools for the company's payment status, finding nothing.

He won't find it there. With linked billing, the beta Claude Platform OAuth feature for charging Claude API usage to a customer's Claude organization, the app's developer can't see that organization's status. He has to ask the customer how their organization pays for Claude API usage.

To be eligible, the organization must pay Anthropic directly. Some organizations billed through a cloud marketplace are able to complete linking, and then every request billed to them gets this error. A successful approval therefore doesn't prove eligibility, and linking the same organization a second time doesn't fix this cause.